The Anthropic managed version of Claude Models on Google Cloud supports Enterprise Frontier Safeguards (EFS) for customer traffic in beta, through the Messages API. EFS places eligible customers' safety data in a bucket held by the serving company or the customer. Its model coverage matches the Claude API exactly: Claude Fable 5.2, 5.1 and 5; Claude Opus 5.6, 5.5, 5, 4.8, 4.7, 4.6 and 4.5; Claude Sonnet 5.6, 5.5, 5 and 4.6; and Claude Haiku 5.5 and 4.5.